**I keep fumbling my Neon connection string and never know whether to use the pooler. Can Supersql help, or does it only handle self-hosted Postgres?**

It covers hosted Postgres too, Neon included. The Supersql plugin in the Claude marketplace has a skill named `supersql-connect-database`, which is about database connection strings that work. It addresses Postgres on PlanetScale, Supabase, Neon, AWS RDS or your own server. Your pooler question is in scope, because the skill deals with choosing the direct address or the pooler. It also covers TLS, a role that can only read, and connection errors. For Claude to reach the database itself, the plugin's listing says you need the Supersql app on your Mac.